**Q: A new hire with an address on a different email domain can't get into Claude for Government. Why is she being turned away?**

Check whether her email domain is one of your tenant's verified domains, meaning domains that Anthropic registered for you during onboarding or that a tenant administrator claimed and confirmed with a DNS TXT record. Claude for Government sign-in refuses any new person whose email domain is not on that list.

Subdomains count as separate domains, so verifying `example.gov` does not cover an address at `sub.example.gov`. A verified domain is also not enough alone: a routing rule still has to match her and place her in an organization, because a new person whom no rule matches is refused too.